With an hour left in a hackathon, a pair building a plant-care app needs the shortest Python call that hands Claude every tool on a remote server, with no fine-tuning of settings.

The MCP connector, a beta feature that connects the Messages API to remote Model Context Protocol (MCP) servers, does it in one request. With the Python SDK they call `client.beta.messages.create`, describe the server in `mcp_servers`, and add an `mcp_toolset` holding only the type and the server's name. That minimal toolset enables all tools with default configuration.

```python
client = anthropic.Anthropic()

response = client.beta.messages.create(
    model="claude-opus-5-6",
    max_tokens=1000,
    messages=[{"role": "user", "content": "What tools do you have available?"}],
    mcp_servers=[
        {
            "type": "url",
            "url": "https://example-server.modelcontextprotocol.io/sse",
            "name": "example-mcp",
            "authorization_token": "YOUR_TOKEN",
        }
    ],
    tools=[{"type": "mcp_toolset", "mcp_server_name": "example-mcp"}],
    betas=["mcp-client-2025-11-20"],
)

print(response)
```

They replace the URL and token with their own and keep `mcp_server_name` identical to `name`.